Attachments do not show up inside the trace of a Claude for M365 turn. Each attached file gets its own root span and its own trace ID, so linking it to a turn relies on the timestamp and on `session.id`, which the span carries. A Claude account or Claude for Government sign-in adds `user.email`. As long as the collector is receiving spans, both sign-in paths, Claude Enterprise and direct provider, produce this span, which is called `file.upload`.